`verdict` and `explanation` are the two fields in the JSON schema for the LLM judge in Claude Academy's Meridian example eval, where a second model grades risk sentences extracted from a fictional consultancy's reports. `verdict` must be `correct`, `incorrect`, or `unknown`. `explanation` is a short account of why the judge decided as it did, and it's what you read to learn what went wrong with an answer. An object with that shape, using an explanation from the August 2026 demo:

```json
{
  "explanation": "The answer converts this explicitly-reassuring routine note into a top risk, which the rubric says is incorrect. The correct answer would have been null.",
  "verdict": "incorrect"
}
```